A vice president of operations needs a simple way to show her board how far automation has come in each workflow and where it is headed. A list of tools hasn't made the picture clear.

Scott MacVicar, Stripe's developer infrastructure team lead, offers a frame in Anthropic's Claude Code case study. He divides the opportunity into four quadrants: humans only, humans with agents, agents with humans, and agents only. Describing Stripe's position at the time, he said: "We're pushing things into humans with agents and agents with humans." He added: "The desire is to get to that top quadrant of agents only." Agents only was Stripe's goal and not its current state. MacVicar sees agents as the path to higher reliability, since he says human actions are measured in minutes and an agent's in seconds.